Dev works in accounts payable and spends hours each week on the same repetitive steps. He wonders whether he can hand that work to an automated helper himself, or whether he has to wait for an engineer to set it up.

Gumloop, an AI agent platform on the Claude Marketplace, addresses his question in its listing, which says that Gumloop "lets anyone at a company build and use agents to automate their work." By that description, building is open to people throughout the company, so Dev can both create an agent and use it. His team also has a say in what the agent runs on: the listing states that teams can choose Claude as the model their agents use. If the accounts payable team prefers Claude, it selects Claude for its agents in Gumloop.